**Q: New Owner on a Claude Team plan here. Where do I actually go to add our vendor's MCP server?**

You add it as a custom connector. An Owner or Primary Owner on a Team or Enterprise plan starts like this:

1. Go to Organization settings > Connectors.
2. Click "Add."
3. Hover over "Custom," then select "Web."
4. Enter the remote MCP (Model Context Protocol) server URL exactly as the provider documents it, including any path, for example `https://example.com/mcp`. Click "Continue."
5. Check the name that Claude filled in, because users see this name in the connectors list.

Don't trim the path from the URL. After the name, you review the Sign-in method that Claude detected and finish by clicking "Add."